**How long should the `description` on a Claude Managed Agents custom tool be? A teammate says the tool name does most of the work anyway.**

Aim for three to four sentences per tool, and write more when the tool is complex. Your teammate is underrating the description: in Claude Managed Agents (beta), it is by far the most important factor in tool performance. The more context the agent's model, such as `claude-opus-5-6`, gets about a tool, the better it is at determining when to use that tool and how. A name like `storage_read` identifies the resource and operation, but the extremely detailed description is where you explain behavior, parameters and limits.